Late on a Sunday, an on-call engineer at a food delivery startup notices that Monday's automated report would read from a database still being migrated. He has only a terminal and an API key, and he wants to put the agent's job on hold without writing any code.

A single curl command to the Claude API's Pause Deployment endpoint (Managed Agents beta) does it. A deployment is the configured instance of an agent that runs autonomously. With its ID in `DEPLOYMENT_ID` and his key in `ANTHROPIC_API_KEY`, he runs:

```bash
curl https://api.anthropic.com/v1/deployments/$DEPLOYMENT_ID/pause \
    -X POST \
    -H 'Content-Length: 0' \
    -H 'anthropic-version: 2026-10-21' \
    -H 'anthropic-beta: managed-agents-2026-04-01' \
    -H "Authorization: Bearer $ANTHROPIC_API_KEY"
```

The POST carries no request body, so the command sets `Content-Length: 0`. The key travels as a bearer token in the `Authorization` header.